A team that discusses problems in Slack can pass one to Claude without leaving the conversation: someone mentions `@Claude` in the channel, describes the work, and reads the results when they come back in the thread. Admins govern the access Claude has in those channels. The product that works this way is called Claude Tag, and it requires a Team or Enterprise plan on Anthropic's first-party service.